**Why an archived memory store is missing from a Bedrock listing**

If a Claude memory store disappears from the list on Amazon Bedrock after being archived, the cause is the default behavior: archived stores are omitted unless the request asks for them. To bring them back into the results of the beta List Memory Stores (Amazon Bedrock) endpoint, change one optional boolean query parameter from its default of false to true. That parameter is `include_archived`.

```
GET /anthropic/v1/memory_stores?include_archived=true
```